Platform availability for on-demand compaction, the feature that returns a conversation summary when a request includes the `compaction` parameter, is beta everywhere it runs. It works on the Claude API, Amazon Bedrock, Claude Platform on AWS, Microsoft Foundry, and Claude Models on Google Cloud in both the Anthropic managed and the Google managed form. Amazon Bedrock's `bedrock-runtime` has a condition of its own: access goes through the InvokeModel API, and the `compact-2026-09-04` beta is sent in the request body.